**Why is `target_email` blank on most of our role grant records? I wanted an email address for every person.**

That field is filled in for only two kinds of grantee. On `role_assignment_granted` and `role_assignment_revoked` activities in the Claude Compliance API feed (`GET /v1/compliance/activities`), `target_email` carries the address of the person who received or held the role when that person is an invitee identified by email address, or an account outside the organization. For members and for groups it is absent or null, which explains the blanks if most of your grants go to them. Those grantees are identified through `target_id` instead: a user ID for a member and a group ID for a group.